Courses on building with Claude are hosted on the academy.claude.com domain, at the address https://academy.claude.com/courses. Each step follows another, since the format is step-by-step lessons. Claude Platform lists Courses as one of its five learning resources, next to Quickstarts, the Claude Cookbook, the use case guides and the Glossary. It is the entry among the five that consists of lessons.